A meal-kit company has a customer-help bot on the Claude API and gives office staff Claude Enterprise. Asked for token counts and spending on both sides, a developer starts reading about Anthropic's product analytics and finds sessions, commits, and active users, none of which is the figure finance requested.

Token usage and cost data is the job of the Usage and Cost Analytics API, which serves both Claude Console and Claude Enterprise organizations. The Claude Code Analytics API and the Claude Enterprise Analytics API are the product analytics APIs, covering Claude Code productivity metrics in the first case and organization-wide engagement, adoption, and cost data in the second.

Another API answers a different kind of question. The Compliance API is for governance and auditing use cases: individual user actions, raw activity events, and conversation content. The spending report belongs with the Usage and Cost Analytics API.